A team's channel-specific guidance for Claude has become outdated, and the team is content with what the Slack channel inherits. Removing the local text takes one Python call with the channel's `slch_` ID:

```python
client = anthropic.Anthropic()

channel = client.beta.organization.claude_tag.slack_channels.update(
    "slch_011CZkZmRt4vNq8sHbYw2KdX",
    settings={"instructions": None},
)
```

The returned channel shows no instructions, and Claude follows just the inherited ones from then on. In the Claude Tag API (beta, Claude Enterprise only), this is called clearing the `instructions` setting.